`ClaudeForFoundationModels` is the Swift package, also called Claude for Foundation Models, that makes Claude available as a server-side language model in Apple's Foundation Models framework. It is licensed under Apache 2.0. The package is in beta, and its source is hosted on GitHub at https://github.com/anthropics/ClaudeForFoundationModels, the same address that an app adds as a dependency in `Package.swift`.